The content round is the ordinary unit of work in `/claude-api hillclimb`: analyze the failures of a Claude-powered app on a fixed eval, apply an edit to the artifact being tuned, then run the eval again. It rests on the premise that the artifact caused each failure. The premise is sound in the first rounds, while easy content gaps remain. After those gaps close, a growing share of what still fails traces to the grader, the harness, the artifact's structure or plain variance, and a content round cannot move those cases.